**I've reviewed plenty of pitch decks, and I'm curious about the middle tier. What does Anthropic's ib-check-deck skill put between the must-fix errors and the cosmetic stuff?**

The middle tier is called Important, and its items are labeled "should fix". In the severity classification of the ib-check-deck skill, part of the Pitch Agent plugin in the anthropics/financial-services repository, it holds four kinds of issue: casual or informal language, vague claims without specificity, terminology inconsistency and missing chart sources. These rank below Critical issues, such as calculation errors, which must be fixed before client delivery. They rank above Minor issues, the polish items such as font or color inconsistencies.